**Why the links between resource files begin with `../`**

A deployment stored at `deployments/nightly.md` reaches its agent through `agent: ../agents/summarizer.md` and its environment through `environment_id: ../environments/cloud.yaml`. The leading `../` is there because each path is measured from the file that names it. An agent file does the same for a skill:

```yaml
skills: [../skills/pr-summary]
```

Resources outside these files are given by ID (`agent_01...`, `env_01...`), and other values pass through as written. This linking scheme belongs to `ant apply`, the Anthropic CLI command (2.18.0 or later) that syncs Claude Managed Agents files. It does not extend to `vault_ids`, which needs IDs.